Fatima operates a support-automation service built on the TypeScript Agent SDK. After the Claude Code CLI process behind a session restarted overnight, her console kept showing three background jobs from before the restart. She had expected an opening message that would set the list straight.

No such message comes. The `background_tasks_changed` message (`SDKBackgroundTasksChangedMessage`, Claude Code v2.1.203 or later) delivers the full set of live background tasks when that set changes, and nothing is emitted at startup. A host that holds on to its old cache keeps stale entries until the next change happens.

The fix belongs in her host code: reset the cached set to empty whenever the session's CLI process starts or restarts. The next membership change, such as a task starting, sends a fresh `tasks` array that repopulates it. A loading state that waits for a first `background_tasks_changed` message should go too, since the console can treat the set as empty from the start.